**Get Project Usage in the Claude API**

Get Project Usage is an endpoint in the beta organization analytics part of the Claude API, documented on the Projects page. It is called with the HTTP GET method on this path:

```
GET /v1/organizations/analytics/projects
```

The response reports activity broken down by project for a given day. Results come back with cursor-based pagination, which means they are delivered in pages and a cursor marks where the next page begins.